A workspace on Claude Platform on AWS has both a workspace ID and a compartment ID, and they fill different slots in a KMS key policy for customer-managed encryption keys (CMEK). The compartment ID goes in the `StringEquals` entry. The workspace ID, recognizable by its `wrkspc_` prefix, goes after `workspace/`, following the region and the AWS account ID. The result, `arn:aws:aws-external-anthropic:<REGION>:<AWS_ACCOUNT_ID>:workspace/<WORKSPACE_ID>`, is the full workspace ARN.